**I never set `onFailure`. Any hook failure blocks the call by default, right?**

Only a timeout does. In Claude Code v2.1.329 or later with Code Mode, the experimental feature where Claude writes JavaScript that makes tool calls, a `command` or `http` `PreToolUse` hook with no `onFailure` value leads to two different outcomes. When the hook times out, the call from code is refused. When the hook fails some other way, such as a missing script, the call goes on to permission checks, with rare exceptions, so it can still run. To have the call refused in both situations, set `"onFailure": "block"` on the hook, using the same value in every settings file that has it.